**Which data is only hidden while the Compliance API is off?**

*I get that some data is lost when Anthropic's Compliance API is disabled. Is anything merely out of reach until we enable it again?*

Yes, two categories come back. Access Transparency events, if your organization is enrolled, go on being recorded, but you can't read them until the Compliance API is on again, at which point the Activity Feed returns them. Plugins, connectors, and connector requests are the other category: keys can't use the `read:compliance_org_data` scope to read them through the Admin API during the off period, and they can once it ends.

Don't extend that to everything. New Activity Feed activity and, for Claude Enterprise organizations, local session transcript content aren't captured while it's off and can't be recovered.